Node-level DNS has to be turned off on sandbox nodes before you enable the egress gateway (the `cma-egress` proxy between sandboxes and the internet) for self-hosted Claude Managed Agents on Kubernetes. A sandbox that can reach it fails its startup checks. Two other cases also call for cluster preparation. If network policies of your own allow cluster DNS, exclude sandboxes from them. If the cluster runs on Azure Kubernetes Service (AKS), meet the AKS requirements for `gateway` mode.